**Do I need to copy GitHub's signing keys by hand to register GitHub Actions for Claude's Workload Identity Federation?**

No key upload is involved. Register GitHub Actions as a federation issuer with `jwks` set to discovery, the option for providers that serve `/.well-known/openid-configuration` at their issuer URL. In the Python SDK, with an `org:admin` OAuth token:

```python
client = anthropic.Anthropic()

issuer = client.organization.federation.issuers.create(
    name="github-actions",
    issuer_url="https://token.actions.githubusercontent.com",
    jwks={"type": "discovery"},
)

print(f"id: {issuer.id}")
```

The printed ID starts with `fdis_`. Registering the issuer is one piece: a federation rule then binds it to a service account, using that ID as `issuer_id`, and sets which JWTs may mint tokens.